A solo founder has written the server that will receive Zoom notifications for his scheduling app. He enters its address in Zoom Marketplace and tries to turn it on, but validation fails and the endpoint can't be enabled.

This is the "URL Validation Fails" case in the webhooks troubleshooting guide of the Zoom plugin, a partner-built plugin in Anthropic's knowledge-work-plugins repository. The symptom listed there is his exactly: the webhook endpoint can't be enabled in Marketplace because validation fails.

The fix is to implement the `endpoint.url_validation` response correctly. That response needs two values together:

```
plainToken
encryptedToken
```

He checks that his server handles `endpoint.url_validation` at all, and that its reply carries both plainToken and encryptedToken. For more on the subject, the guide refers to `verification.md`.